**Is there a length limit on plugin names? Validator says "not accepted by Claude Desktop."**

There is for Claude Desktop: 128 characters at most, for both marketplace names and plugin names. The name must also consist of letters, digits, `.`, `_`, and `-`, and its first character has to be a letter or digit. When a name falls outside those limits, Claude Code's `claude plugin validate` command gives one of these warnings:

```text
Marketplace name "<name>" is not accepted by Claude Desktop
Plugin name "<name>" is not accepted by Claude Desktop
```

Rename the marketplace or plugin to fit, shortening it or swapping out disallowed characters as needed, then validate the marketplace directory again.